**Could I start editing config for the next MCP tunnel release while a colleague checks its signatures?**

Hold off on edits. For an MCP tunnel in Claude Enterprise, no file should change until the new release has passed verification. The upgrade runs in this sequence:

1. Verify the release.
2. Rebuild any images that you built yourself.
3. Prepare the new release.
4. Apply the change.
5. Test the tunnel with a tool call.

Repeat all five steps for each install of the tunnel stack, so two installs mean two full passes. If your tunnel's page shows a Beta badge or Beta token, or has no Connect tokens section, read the guidance on upgrading from the research preview before step 1.